A solo developer running a podcast-notes service wants an autonomous agent to tidy up show summaries. She already works in Claude Code every day and would prefer not to assemble the first setup by hand.

Claude Code can set up a Claude Managed Agents agent for her. Managed Agents is the beta Claude Platform feature for autonomous agents, where an agent means a model, system prompt, tools, MCP servers and skills. In Claude Code she enters this command:

```text
/claude-api managed-agents-onboard
```

The command starts with `/claude-api`, followed by the argument `managed-agents-onboard`. It is an alternative to working through the manual path herself, which consists of creating an agent, setting up an environment, starting a session and streaming the agent's responses.